A chat product built around a friendly, conversational voice may find its replies more direct and opinionated than intended, with emoji used sparingly and validation-forward phrasing kept to a minimum. Adding a tone instruction to the prompt addresses the gap:

```text
Use a warm, collaborative tone. Acknowledge the user's framing before answering.
```

The direct style that this instruction adjusts is the one Claude Opus 4.8 tends toward in its writing.